**Satisfying Zoom SDK callbacks that an app never uses**

Suppose a Windows app built on the Zoom Meeting SDK has no user login and ignores AI Companion status. It still has to define the matching pure virtual callbacks, yet it has nothing to do in them. For this case the Zoom plugin's Virtual Method Implementation Guide, in `anthropics/knowledge-work-plugins`, says an empty body is fine. Without user login, `AuthServiceEventListener::onLogout()` never fires, and `MeetingServiceEventListener::onAICompanionActiveChangeNotice(bool bActive)` can be left blank too. The guide calls this pattern the minimal implementation, or empty stub.

```cpp
void MeetingServiceEventListener::onAICompanionActiveChangeNotice(bool bActive) {
    // We don't care about AI Companion status
    // Empty implementation is fine
}
```